The `messages` list holds the conversation in each example of an Amazon Bedrock finetuning dataset for Claude. The August 2024 Claude Cookbook tutorial for Claude 3 Haiku sets four rules for it. The list needs at least two messages. Its first message must come from the "user", and its last must come from the "assistant". User and assistant messages must alternate. The smallest list that satisfies all four is a single exchange:

```json
[{"role": "user", "content": "user message"}, {"role": "assistant", "content": "assistant response"}]
```